**Cleaning up old Azure keys when one of them protects Claude data**

Someone tidying an Azure Key Vault might consider deleting a key and pointing Claude at a fresh one. Both halves of that plan fail. Claude Platform workspaces and Claude Enterprise organizations keep the key they were given, since removal and replacement aren't possible, and data protected by a deleted key is beyond Anthropic's ability to recover. These limits come with customer-managed encryption keys, known as CMEK.